**Q: If none of my platforms returns any positions, does /alts-brief still have to suggest at least two follow-ups?**

No. The /alts-brief skill in Anthropic's Claude for Financial Advisors plugin normally closes the chat with two to four directions to go deeper, but two is a floor only for a run that produced something. Claude is told to offer only directions the run can actually deliver. A fund-level look qualifies only for positions a platform returned, and a sleeve whose reads came back empty or `NOT CONNECTED` is not something waiting to be shown.

Where no read returned positions at all, the close is shorter rather than padded. It offers the manual fallback, which is uploading a statement or export or pasting position details, in place of the directions.